Priya's desktop assistant polls a Model Context Protocol (MCP) server until a report job finishes. One job never does. Every `tasks/get` reply shows `input_required`, and her loop waits only for `completed`.

Her client is missing a step from the persistent, Tasks-based workflow of Multi Round-Trip Requests (MCP proposal SEP-2322, Final, created 2026-02-03). On seeing `input_required`, a client MUST call `tasks/result` to get the input requests, which are the server's questions. It SHOULD then build the answers and send them through `tasks/input_response`:

```json
{
  "jsonrpc": "2.0",
  "id": 4,
  "method": "tasks/input_response",
  "params": {
    "inputResponses": {
      "echo_input": {
        "action": "accept",
        "content": { "input": "Hello World!" }
      }
    },
    "_meta": {
      "io.modelcontextprotocol/related-task": {
        "taskId": "echo_dc792e24-01b5-4c0a-abcb-0559848ca3c5"
      }
    }
  }
}
```

Here `echo_input` matches the key the server used in `inputRequests`. Protocol changes made after finalization appear only in the current specification and its changelog.